**Q: This is our first time loading wallets into Tres Finance and I'm not sure which mode to use. I figure balances only is the sensible default since it's faster?**

For first-time onboarding the recommendation goes the other way. When a user is unsure, the tres-data-collection-commit skill in the TRES Finance plugin for Claude Code recommends full data collection as the default for first-time onboarding. Balances only skips transactions, and skipping transactions means the ledger will be empty even after the commit succeeds. Full data collection is slower, but it gathers the transaction history together with current balances and produces a complete ledger. Balances only fits an up-to-date balance snapshot, for example before running balance validation.